Container reuse is the way the Claude API's code execution tool carries state from one request to the next. The tool runs Claude's code in a sandboxed container on Anthropic's infrastructure, and the response identifies that container in `container.id`. An application extracts this value and passes it to subsequent requests so that they work in the same container. Files are preserved this way. Python variables are preserved when programmatic tool calling is in use, which is the feature in which Claude's script calls tools from inside the container. Containers persist for 30 days.